A penetration-test reporting tool sends the same long, cached reference material with each request to Claude Mythos 5. Finance wants to know how spending would shift on the newer model.

Claude Mythos 5.2 (`claude-mythos-5-2`) costs $8 USD per million input tokens and $40 USD per million output tokens. Claude Mythos 5 costs $10 USD and $50 USD. The steepest drop is in prompt cache reads, the input tokens served from the prompt cache. They cost $0.20 USD per million tokens on Claude Mythos 5.2, against $1 USD on Claude Mythos 5. The cache read price varies by model, so neither figure applies generally.

For this tool, 100 million cache-read tokens come to $20 USD on Claude Mythos 5.2 and $100 USD on Claude Mythos 5. Claude Mythos 5.2 is available only to organizations verified through Anthropic's verification programs, such as the Cyber Verification Program.